A value saying that Claude is on can override an organization's Slack defaults even though a channel and its workspace store nothing about it. In the Claude Tag API, a beta for Claude Enterprise organizations, this occurs when the same Slack channel is also set up under a different workspace of its Enterprise Grid and has `true` stored there. The model, instructions, environment, guest policy and reply mode don't carry over by this route. The single setting that does is `enabled`.